**Q: My calendar is packed, and half of it is internal check-ins. Is the Business Pulse report going to copy every one of those meetings into its weekly view?**

No. The "This Week" part of the business-pulse output template in Anthropic's Small Business plugin is a short list of meetings and deadlines, limited by the instruction "3–5 items max." The template also says to "Omit internal-only calendar noise," so purely internal entries like your check-ins are meant to stay out. Its placeholder for an item asks for the meeting or deadline, the external party involved and why it matters.